**Decision guide: does the Exa Deep Research plugin match the task?**

This guide compares a task against what the Claude marketplace says about Exa Deep Research, the plugin found at claude.com/marketplace/plugins/exa. A match means that the plugin's listing names the use.

*Is the task about a named subject area?* Four areas appear in the listing's description of the plugin's MCP tools and research skills:

- A broad look across the web corresponds to "comprehensive web search".
- Finding individuals corresponds to "people discovery".
- Learning about a business corresponds to "company research".
- Looking for scholarly writing corresponds to "academic papers".

*Does the task fall outside those four?* The listing ends its list with "and more" and does not spell out the remainder. A different subject is therefore neither promised nor ruled out by that wording.

*What kind of operation is needed?* Exa Deep Research provides Exa AI web search for locating material. It also provides content fetching and extraction, and it offers multi-step deep research for questions that take more than one step.

*In what form does the capability arrive?* The plugin delivers these functions through MCP tools and through skills.

As an example, an analyst who wants to find web material on a company, pull out its content and then continue researching over several steps would be drawing on company research, web search, content extraction and multi-step research. All four are capabilities that the marketplace listing attributes to Exa Deep Research.